**Eval design question. To compare Claude Sonnet 5 with Claude Sonnet 4.6 fairly, what do I hold constant?**

Hold observed thinking length constant, not the effort label. The effort parameter uses level names on both models, but a given name does not mean the same intelligence on each. Roughly, Claude Sonnet 5 at `high` is comparable to Claude Sonnet 4.6 at `max`, and Claude Sonnet 5 at `medium` is comparable to Claude Sonnet 4.6 at `high`.

A `high`-versus-`high` table therefore compares mismatched settings. Measure how much each model actually thinks at each level on your test set, then pair the configurations whose thinking lengths are similar. Use the cross-model mapping only as an approximate starting point.